Long context pricing can start to apply partway through a turn on some models, even if the first request did not trigger it. An extra cache write is also possible once the most recent write falls outside prompt caching's lookback window. Both effects come from earlier output enlarging the prompt across resuming requests, which is how the Claude API's beta Resumable Messages feature continues a turn.